Your server's inference provider is the party that charges for risk detection in self-hosted Claude Managed Agents. Risk detection reviews sessions, and every review makes a call to Claude Haiku 5.5. Those calls travel through the inference provider, and the provider bills you for them. That holds for the first check, which covers the last 28 days of sessions, and for the daily checks that follow.